# Message lookup: errors when saving EFS workspace storage settings

This table is for admins who select a customer-owned Amazon S3 bucket for a workspace in the Claude Console under Enterprise Frontier Safeguards (EFS), which is in beta. Two settings are involved: **Sealed Safety Data storage** and **Safety Case and Transcript storage**. The first three rows concern a refusal under the second setting and assume that the bucket's IAM roles don't have fixed names such as `anthropic-efs-ingest`.

| What the error shows | Response |
| --- | --- |
| A single failed check, beginning "Another organization's External Storage" | Contact your Anthropic account team. |
| The bucket can't store Cases and transcripts, or storage can't be attached for transcripts yet | Contact your Anthropic account team. |
| Other failed checks | Correct what the checks list, then save the workspace again. |
| Anthropic can't check the bucket's setup | Confirm that the bucket is still selected under both settings, then save again. Escalate if the error repeats. |
| Nothing beyond workspace settings failing to update | Follow the same steps as in the row above. |
| EFS needs Anthropic Human Review off | Nothing was saved. See the note below. |
| Anthropic doesn't offer Human Review of data in your own storage | Nothing was saved. See the note below. |

The two Human Review messages leave the workspace exactly as it was. Switching off Anthropic Human Review depends on two conditions, and both must hold: Anthropic has approved it for your organization, and your organization's policy doesn't require Anthropic Human Review. Find out which condition is unmet before you try again. When both are met, reload the page and repeat the save, and contact the account team if the message returns.